`com.anthropic.helpers.MessageAccumulator` removes a manual step from streaming code in the Anthropic Java SDK. A Claude stream delivers deltas, which are incremental pieces of the reply, and the accumulator rebuilds the finished message from the stream events, so the application never concatenates those pieces itself. For streams opened through `client.beta().messages()`, the class to use is `BetaMessageAccumulator`.

```java
MessageAccumulator accumulator = MessageAccumulator.create();
try (StreamResponse<RawMessageStreamEvent> streamResponse = client.messages().createStreaming(params)) {
    streamResponse.stream().forEach(accumulator::accumulate);
}
Message message = accumulator.message(); // throws unless the stream was read to its end
```